`"path_prefixes": []` appears in the response for a Claude Tag Bundle credential created without path prefixes, and such a credential covers every path on its `allowed_hosts`. Claude can also use it with any HTTP method. Anyone who can work with Claude where the Bundle is attached can have Claude use the credential, so give the secret only the access Claude needs. This applies to credentials added through the Claude Tag API, a beta for Claude Enterprise organizations only.